On memory store endpoints, `agent-memory-2026-07-22` takes the place of `managed-agents-2026-04-01`, the header that covers the rest of the Claude Managed Agents beta. The two do not stack. A raw HTTP request to one of these endpoints carries the memory header alone:

```
anthropic-beta: agent-memory-2026-07-22
```

If the same request also sends `managed-agents-2026-04-01`, it is rejected with status 400.